# Questions about List Plugin Marketplaces results

These answers cover `GET /v1/organizations/plugin_marketplaces`, the Claude API endpoint through which Claude Enterprise organizations list the marketplaces that hold their Plugins.

**Why is our library marketplace missing?** The library marketplace is the organization-owned `manual` marketplace that catches uploads naming no marketplace. It is created when something is first put in it and is absent from the list before then.

**Can a script add a marketplace or attach a repository?** Not with the Plugins API. Creation, repository connection and deletion are all done in claude.ai.

**Why does Anthropic's catalog never show up?** Its source is `directory`, which this endpoint never lists. The useful `source` filters are `manual` for uploaded Plugins and `github`, `gitlab` or `public_git` for Git-synchronized ones. A separate filter, `owner_type`, takes `organization` or `user`, the second meaning members' personal marketplaces.

**Why is `default_installation_preference` null?** The marketplace is a member's personal one. Organization marketplaces carry `required`, `auto_install`, `available` or `not_available`, applied organization-wide to each Plugin lacking its own setting.

**Is a null `sync_status` an error?** No; it means that no synchronization has been attempted, which is always the case for `manual` marketplaces. Afterwards the field shows the latest outcome: `success`, `in_progress`, `failed_content`, `failed_transient`, `failed_auth` or `failed_limits`.

**Why did `last_sync_read_sha` stay the same after a new attempt?** An attempt that ends `failed_transient` or `failed_auth` does not touch it. The field holds the commit read by the last attempt that reached the repository, accepted or not. It is null before the first such read and for marketplaces without repository synchronization.